Ingrid runs infrastructure for a logistics firm whose API tokens live in a secret manager that belongs to neither AWS nor Google Cloud. She wants Claude Code's self-hosted Agent Proxy, running on a VM, to add those tokens to sessions' requests, and she has been copying them over by hand after every rotation.

The proxy reads AWS Secrets Manager and Google Cloud Secret Manager itself, but no other secret manager. For Ingrid's store, the supported approach is a root script that copies each secret into a file. She then names each file in the proxy's secrets file, the list of entries that tells the proxy where each value comes from, with a `material` value such as `file:/run/agent-proxy-secrets/example-api-token`. A `file:` value is read on every request, so a refreshed file applies without a restart. In Kubernetes, she would use her own sync to keep a Secret current in place of the script.